The protocol title page produced by Step 2 of Anthropic's clinical-trial-protocol Claude Code skill (anthropics/healthcare) is a formal cover page that appears before Section 1. It is meant to resemble industry-standard protocols, such as those of pharmaceutical companies. Its seven parts, in order, are:

1. Metadata table
2. Protocol identifier
3. Confidentiality statement
4. Sponsor information
5. Full title
6. Regulatory identifiers
7. Footer, giving the protocol identifier with version and date plus a confidentiality marking